`harness/verify.py` is the file the Agent Battle runbook points to for top-3 prize verification after the event. In Anthropic's Claude Managed Agents Minecraft workshop, it is used to replay the winners' run logs against the scores they claimed. The final standings themselves come from the `/admin` panel, where the host clicks Download backup; the JSON file that results is the record of how everyone placed.